**Which role has to accept the Enterprise Frontier Safeguards terms, and at what point in the process?**

An Organization Admin accepts them, and only after Anthropic confirms that your organization is eligible. The place to do it is the Programs page in the Claude Console, at platform.claude.com/settings/programs.

That acceptance is the middle step in getting Enterprise Frontier Safeguards (EFS), which is in beta, for your organization's own use. Before it, check whether the Programs page shows **Enterprise Frontier Safeguards**, and apply for it if the entry is missing. Afterward, follow the EFS setup guide for your platform. Access works differently elsewhere: through your Anthropic account team on Claude Models on Google Cloud (Google managed), and through AWS on Amazon Bedrock.